A hand-written HTTP call that lists webhook endpoints can come back `404` even though the path `/v1/organizations/webhooks` is spelled correctly. One cause is a missing header. Organization webhooks are in beta on the Claude API, and a request without the beta header is answered with `404` where a developer might expect `400`. Code that goes through the SDK or CLI already sends it, while raw HTTP code must include `anthropic-beta: webhooks-2026-10-07` on each request.